**Amazon Bedrock and Claude**

Amazon Bedrock is a place where Claude models can be run. Claude is the family of models made by Anthropic, and Bedrock is one of the routes by which those models are used. When someone asks whether Amazon Bedrock offers Claude, the answer is yes: a person or team can run Anthropic's Claude models through it. The Claude Help Center keeps a collection of articles under the name Amazon Bedrock, covering topics such as getting access to Claude there and which AWS Regions have Claude models available.